Doctolib's multi-agent risk assessment framework was under construction at the time of Anthropic's Claude Code case study of the healthcare company. It was meant to take the place of a single review agent. In the framework, agents cover privacy, security and other critical dimensions in order to decide how much attention each code change needs.